**Shared state across meeting participants**

A poll, a shared whiteboard, a text editor or a dashboard used inside a Zoom meeting has several participants working on one shared state at the same time. Zoom Apps built this way are called collaborative Zoom Apps, and the comparison offered for them is "like Google Docs for Zoom meetings". That description comes from the Collaborative Apps use-case guide in the Zoom plugin for Claude, found under the partner-built folder of Anthropic's knowledge-work-plugins GitHub repository.